Priya runs a yeast genetics lab and has picked up her AI habits from hallway tips and half-remembered threads. She wants something organized that she can finish in an afternoon, and she wonders whether it will give her a credential to list afterward.

Claude Academy offers a course called AI Fluency for Scientists, currently in beta. It is a structured program that teaches scientists how to approach their work in an AI-fluent way. The course contains 40 lessons and takes about 3 hours in total, so it fits the afternoon Priya has in mind. Most lessons are hands-on exercises in Claude. On the credential question, the answer is no: AI Fluency for Scientists has no completion badge. Priya would take it for what she learns and builds during the lessons.